**What do I actually get out of running `/claude-api preserved-thinking-migration`? I already read what `migrate` says.**

You get two deliverables: a break profile and the changes to your harness. The `migrate` subcommand explains preserved thinking, the Claude API check that a replayed `thinking` block's `signature` matches the conversation on models such as Claude Fable 5.2 and Claude Haiku 5.5, and it lists the append-only form of each edit.

`/claude-api preserved-thinking-migration` is the executable form of that material, meant for a harness that already exists. It scans for the edits your particular harness makes and proves them with the API's own response. It then fixes them one at a time and re-measures in the same way to prove each fix.